**Self-check: five questions on MCP tunnels**

An MCP tunnel connects Claude to a Model Context Protocol (MCP) server that sits inside a private network. Answer each question before reading the response beneath it.

**1. Which products support MCP tunnels, and at what stage?**

Claude Platform and Claude Enterprise both do. Tunnels are available in Claude Enterprise, while Claude Platform offers them as a research preview.

**2. What decides whether you set up the tunnel on Claude Platform or in Claude Enterprise?**

The deciding factor is where the private server will be used. Pick the product in which you want Claude to work with that server.

**3. Your company has a working tunnel in Claude Enterprise. A developer now wants the same server on Claude Platform. Is the existing tunnel enough?**

No. Each product needs its own tunnel, even when both point at one server, and access has to be obtained for each product too.

**4. Whom do you approach for access?**

That varies by product. For Claude Enterprise, ask your Anthropic account team. For Claude Platform, submit a request for access to the research preview.

**5. Name the three ways to connect Claude, without a tunnel, to an MCP server that is reachable from the internet.**

They are the Messages API MCP connector, the Claude Managed Agents MCP connector, and a custom connector in claude.ai.